To confirm that self-hosted Claude Managed Agents servers survived a move to a direct database connection or to PgBouncer session mode, let any restart complete first and start a session afterward. That move is preparation for upgrading to 0.20.0, and it can be undone later. Once staying on 0.20.0 is certain, the servers may go back to transaction mode, provided they sit behind PgBouncer 1.26 or later.